**Q: I use Claude Cowork, not Claude Code. Do I need to run the same terminal commands to get community plugins?**

No. Under "Using this marketplace," the anthropics/claude-plugins-community README treats the two products separately. For Claude Cowork, its instruction is to install plugins from claude.com/plugins. The `claude plugin` terminal commands appear only under the Claude Code heading. The same README also carries a deprecation warning: the repository will be archived and then deleted, users should find plugins at claude.ai/plugins instead, and plugins installed from this marketplace may stop loading and should be installed again from there.